Update User, part of Anthropic's organization API, updates a member's organization role. It is called with the POST method, and the member whose role is being changed is identified by the user ID in the path:

```
POST /v1/organizations/users/{user_id}
```

The same path with GET retrieves the member (Get User), and with DELETE it removes the member (Remove User).